**Prompt suggestions in the Claude Code VS Code extension**

Prompt suggestions offer a possible next prompt. Claude Code 2.1.325 (November 13, 2026) brought them to the VS Code extension wherever the terminal shows them. Pressing Tab accepts the suggested prompt. To turn suggestions off, put this value in Claude Code's settings.json:

```
promptSuggestionEnabled: false
```